**We run the Common Room watchlist every Monday. Why does it never say a champion move is new, and how do I stop seeing the same moves each week?**

The wording is deliberate. The watchlist skill in the Common Room plugin (anthropics/knowledge-work-plugins) tells Claude to report every champion move as "role started [Month YYYY]", to list moves newest first, and never to describe one as new or recent. The date available is the month the role began, and detection often lags it by weeks or months. Because the job-change query covers 90 days, a weekly run can return moves you have seen before. The scheduled task's prompt can list the moves already reported, so that later runs skip them.